**Unlink route and customer email**

The route you use to unlink a Linked billing customer (Claude Platform OAuth, beta) determines whether Anthropic emails them.

| Where you unlink | Email from Anthropic |
| --- | --- |
| Claude Console | None |
| Back end, through `auth.claude.com` | To the customer's Admin and Billing members |
| Back end, through the Claude API | To the customer's Admin and Billing members |

Anthropic gives no guarantee that an email is sent or delivered. Send the customer your own notice on every unlink, whichever route you take.